**Briefing: Metal in the Claude marketplace**

Metal is listed among the plugins in the Claude marketplace on claude.com, under the tagline "Access your deal intelligence". The listing carries an "Add to Claude" link, and it describes Metal as a way to search seven kinds of records that belong to the user's firm: companies, deals, documents, people, activities, lists and workflows.

*What it is for.* The listing names five uses. A user can find relevant firm history, inspect source documents, review deal context, map contacts and run approved workflows. Four of these concern looking up and reading information, while the fifth concerns starting a process.

*Conditions.* Two qualifications appear in the listing's description. The first is that the work is done "while respecting each user's Metal permissions", so the permissions that count are those of the individual user in Metal. The second is that the workflows Metal runs are described as approved workflows.

*Workflow tools.* A tool is a named operation that the plugin provides to Claude. Five of Metal's tools concern workflows:

- `list_workflows`
- `get_workflow`
- `list_workflow_runs`
- `get_workflow_run`
- `run_workflow`

The names separate a workflow from a run of that workflow. The first two tools refer to workflows themselves, the next two refer to workflow runs, and `run_workflow` matches the listing's statement that Metal can run approved workflows.